A freelance translator in Europe handles her own payments and paperwork between assignments, and she wonders whether any banking service is built for someone without an accountant on staff. Qonto serves that kind of customer. According to Anthropic's customer case study on Qonto, it is a medium-sized financial services company in EMEA (Europe, the Middle East and Africa), and more than 600,000 businesses across eight European markets run their banking and bookkeeping on it. Its customers run their own businesses: they are solopreneurs, freelancers, newly created companies and small teams, and few of them have a finance team behind them. Sophie Cornay, Business Unit Manager of Qonto's AI Lab, said of these customers: "They are not finance experts and they don't want to be."